**What discount rate counts as reasonable in the initiating-coverage skill? Is it the same band for a tech name and a mature business?**

The bands differ by company type. The WACC reasonableness check in Task 3 of the initiating-coverage skill (anthropics/financial-services repository) tests the weighted average cost of capital, or WACC, against these ranges:

- Typical companies: 8-14%
- Tech or high-growth companies: 10-14%
- Mature or stable companies: 7-10%

The mature range starts at 7%, one point below the floor of the general range, and the two specific bands meet at 10%. A 9% WACC would therefore sit inside the range for a mature company but below the range for a tech or high-growth one.